`pinterest-ads-budget-pacing` is the budget skill in Pinterest Ads Optimizer - Automations.app, a plugin listed in the Claude marketplace. Its description on claude.com reads: "Review Pinterest Ads budget pacing and propose capped budget scenarios without changing spend." The skill therefore reviews and proposes but does not alter spend, which matches the plugin's billing as 12 read-only skills.